An integration that counts on six years of local session transcripts (sessions on users' machines) from the Compliance API can find them expiring sooner. Anthropic's 6-year default gives way to a shorter limit chosen by the organization, and raising that limit later restores nothing that has already lapsed. Export every transcript you need for longer while it is still within its window. The setting responsible is the organization's custom conversation retention period, when it has a finite value.